Halfway through legal review, the Primary Owner of a small behavioral health practice can't tell how a clause in the agreement with Anthropic applies to her team. She starts drafting a message and considers pasting in a real patient conversation as an example.

Questions about the Business Associate Agreement (BAA), the Implementation Guide for HIPAA Entities, or the unified HIPAA configuration on Claude Enterprise plans go to the organization's Anthropic account team. An organization without an account team contacts Anthropic's support team instead.

The patient conversation has to come out of the draft: a support request must not include protected health information (PHI). She can describe the feature and the clause in general terms. Asking before she applies the configuration makes sense, because it affects the whole organization and can't be undone.